**The two required exports of a listener file**

An event-driven script in the email-agent demo (Anthropic's claude-agent-sdk-demos repository) has to state how it is configured and what it does when triggered. Every listener file therefore exports a `ListenerConfig` object named `config` and an async function named `handler`, and neither may be left out.

```typescript
export const config: ListenerConfig = {
  id: "unique_listener_id",
  name: "Human Readable Name",
  enabled: true,
  event: "email_received"
};

export async function handler(email: Email, context: ListenerContext): Promise<void> {
  await context.notify("Notification message");
}
```

In the demo's TypeScript types, this pair is `ListenerModule`, where `handler` has the signature `(data: any, context: ListenerContext) => Promise<void>`.